Reduce Latency sits in a part of the Claude Platform docs that is easy to overlook, under the `test-and-evaluate/strengthen-guardrails` path. Its full URL is `https://platform.claude.com/docs/en/test-and-evaluate/strengthen-guardrails/reduce-latency.md`. The page lists the ways to reduce latency when working with Claude, and it also describes how to measure latency.